One driver can account for more than 100% of a variance when other items offset it. In an illustrative revenue case with a total variance of +$550K, volume growth of +$800K is 145% of that total, while churn / contraction of -$350K counts as -64%. Listing every driver's amount, its share of the variance and a running cumulative figure, down to a total row of 100%, produces the bridge reconciliation table that the variance-analysis skill of Anthropic's finance plugin, in the knowledge-work-plugins repository, uses to complement a waterfall.